Anthropic's webinar series "Claude in Production: Executive Briefings" draws its speakers from three groups: Anthropic's security and product leaders, Anthropic's researchers, and guests from customers and partners. Anthropic describes these speakers as "the people who do the work." The briefings they give are live and are meant for technology and security leaders.